`investigation-query` is a skill in the Employment Counsel Plugin (`employment-legal`), part of Anthropic's claude-for-legal GitHub repository. It answers questions against an open investigation log, the record of entries kept for an investigation. The skill covers four kinds of question: what witnesses said, where accounts conflict, what gaps exist, and what the strongest evidence is on each issue. Like every output of the plugin, its answers are drafts for attorney review, not legal conclusions.